When configuring an identity provider to mint client assertions for the Claude Platform OAuth beta, a developer might be tempted to set the audience to `https://auth.claude.com/v1/oauth/token` or to the app's client ID. Both choices are wrong, and so is listing several audiences. The correct single value is found on the OAuth app's **Client authentication** tab under **Expected audience** (`https://auth.claude.com`, for example), and it belongs in the JWT's `aud` claim.